**No new key for Claude Science and Microsoft 365 transcripts**

A Claude Enterprise organization holding a Compliance Access Key with the `read:compliance_user_data` scope could read two more kinds of transcript from August 26, 2026: Claude Science sessions, and Claude for Microsoft 365 sessions in Outlook, Word, PowerPoint, and Excel. These came, in beta, from the local session endpoints of the Compliance API. On the same date, the session endpoints dropped their beta status for Claude Code and Cowork sessions.